A screen printer has a helper coming in for the afternoon. The printer needs one sheet showing how many of each shirt to produce, and the helper needs another showing what goes into each buyer's parcel.

Both sheets fall under `packing-list`, a skill in the Order Management for Etsy plugin from the Claude marketplace. It makes a packing list or a production list from Etsy orders, grouped either by order or by product. The lists carry options, quantities and exact personalization, meaning the custom text a buyer asked for. Grouping by product suits the printer's production run, and grouping by order suits the helper who is filling parcels. The skill is meant for requests such as a pick list or packing slip text, which the seller asks for in chat.